**What's the least fiddly way to switch on prompt caching with the Claude API?**

Use automatic caching, which is also the recommended approach. Add `cache_control: { type: "ephemeral" }` as a top-level parameter of `client.messages.create`, beside `model` and `max_tokens`. The API then caches the last cacheable block in the request, so you don't have to pick a block and mark it yourself. In the TypeScript SDK:

```typescript
const response = await client.messages.create({
  model: "claude-opus-5-6",
  max_tokens: 16000,
  cache_control: { type: "ephemeral" }, // auto-caches the last cacheable block
  system: "You are an expert on this large document...",
  messages: [{ role: "user", content: "Summarize the key points" }],
});
```

Marking individual content blocks with `cache_control` is the alternative for cases that call for finer control.